**Q: Fixed what was blocking Claude Code from watching my PR. Do I have to rerun `/ship` and sit through the review again?**

Usually not. `/steward` starts the watch, Claude's ongoing work on your pull request, with no second review. If your branch has no pull request yet, open one before you type it.

`/ship` is the right command in two cases: the message told you to run `/ship` again, or your branch on GitHub has no pull request.

Whichever command you type, include any base branch that you named the first time. If you originally ran `/ship origin/develop` and neither of those two cases applies, type:

```
/steward origin/develop
```